Two passes through the same grade-level text make up close reading for students in grades 3–5: one for gist, and another with a purpose for annotating that has been assigned to them. The text is not leveled. Before those reads, the lesson begins with a single focused prompt that calls up what students already know while letting them meet the text fresh. These are the Launch and Close Reading phases of the grades 3–5 ELA arc in Anthropic's `k12-lesson-plan-creation` skill.